Which rule to apply, which non-human identity to act as, and which organization is involved must be stated each time a workload trades its JWT for an Anthropic access token. Those three values are the federation rule ID (`fdrl_...`), the service account ID (`svac_...`), and the organization ID. A fourth, the workspace ID, is added under one condition: the rule covers more than one workspace. Together they travel in the token-exchange request of Workload Identity Federation for the Claude API.